# Editing pass: four sentences in a usage report that the Compliance API Activity Feed does not support

A draft monthly report drew on the Compliance API Activity Feed, which lists an organization's activities newest first. Four of its sentences needed correction.

**"Staff read the planning project 412 times."** The number came from `claude_project_viewed`. Activities of the `claude_*_viewed` family, including `claude_chat_viewed` and `claude_file_viewed`, are written whenever a Claude app loads the content from Anthropic's servers, and repeat loads each count. The web, desktop, and mobile apps load at different moments, sometimes in the background, and can show a cached copy with no load at all. Totals therefore vary by platform and track neither messages sent nor screens viewed. Corrected: "Claude apps loaded the project 412 times."

**"Every `user_actor` row is something the user did."** That actor type appears for a signed-in claude.ai or Claude Console user, with `email_address`, `user_id`, `ip_address`, and `user_agent`. Processes that Anthropic runs on the user's behalf can carry the same label instead of `system_actor`.

**"Memory updates from `0.0.0.0` were automated."** On `platform_memory_store_created`, `platform_memory_created`, `platform_memory_updated`, and `platform_memory_deleted`, that `ip_address` says only that no client address was recorded. It leaves open whether the user or Anthropic acted.

**"Chats with no deletion event still exist."** Deletions performed by the organization's retention policy leave no `claude_chat_deleted`, `claude_project_deleted`, or `claude_published_artifact_deleted` activity, so the absence of one proves nothing about existence. What the feed does capture is an admin editing the policy, shown as a `data_retention_periods` update within `claude_organization_settings_updated`.